The `Review` sheet in the Excel workbook of Anthropic's tabular-review skill (corporate-legal plugin) colors each cell according to its state. Cells in the `answered` state have no fill. Cells marked `unclear` or `needs_review` are filled with `#FFF2CC`, a light yellow. Cells marked `not_present` are filled with `#EFEFEF`, a light gray. These rules are set out in the skill's Excel Output Spec.